The account Claude Tag uses in a tool should carry only the role the work needs, and read-only if the tool has that option. How it gets created depends on the tool. Where service accounts exist, make one in the admin settings, limited to read-only or to a specific project, and send no email invite. Elsewhere, invite Claude's email address like a new teammate, accept from Claude's inbox, and set a password while completing the account. In Claude Tag's tool setup, this step is **Add Claude to the tool as a member**.